An insurer's technology director wants staff to use Claude inside their spreadsheets, slides, documents and mail. The company already runs its language models through Bedrock, and she would like the Office experience to use that same setup.

Anthropic's anthropics/financial-services repository has tooling for this in the directory `claude-for-msft-365-install/`. It is admin tooling for firms that run Claude inside Excel, PowerPoint, Word and Outlook via the Microsoft 365 add-in. It provisions the add-in against the firm's own cloud instead of Anthropic's API. The options are Vertex AI, Bedrock or an internal LLM gateway, so her Bedrock setup is covered.

Her admin installs it as a Claude Code plugin and starts setup:

```bash
claude plugin install claude-for-msft-365-install@claude-for-financial-services
/claude-for-msft-365-install:setup
```